While drawing a data-flow chart for a veterinary appointment assistant built on the Claude API, a developer reaches the box marked "retention ends" and wonders whether anything is ever kept longer, and how she would find out.

In rare cases Anthropic does preserve specific content beyond the standard retention window. One example is a safety review that confirms severely harmful content, which must then be retained for an ongoing investigation. Access Transparency, the Claude Platform feature for eligible customers that records human access to their data by Anthropic personnel, makes this visible. When content is preserved, an event of type `cmek_preserve` is written to the organization's Compliance API Activity Feed. The developer adds a branch to her chart for preserved content and reads the feed filtered with `activity_types[]=cmek_preserve`. The events are readable only while the Compliance API is turned on.